An open-source maintainer plans to alter a few lines in two existing files and wants reviewers to see the before and after together. In the html-plan plugin, the `doc-code` block shows such a change when she adds the `diff` attribute and `file="path"`, then pastes unified-diff lines as the block's source text. The gutter (the line-number column) takes its numbers from `start="N"` or from a hunk header of the form `@@ -a,b +c,d @@`.

Two rules apply. Each block covers one file, so her two files need two blocks. Lines must never be cut out of the middle of a hunk. She can also skip the "sketch" label that html-plan asks for in the `title` of code that does not exist yet: a diff is already a proposal, so it does not need one.